Allowing `*.svc.ms` doesn't always restore Word and PowerPoint reading for the local Microsoft 365 connector, the Microsoft 365 server built into Claude Desktop on 3P. When those files remain unreadable although search, mail, calendar, and Teams work, the administrator needs the name of the host that is still blocked so that it can be allowed too. That name is found in the log of the firewall or proxy. A failing pinned proxy is another possibility where the deployment sets `egressProxyPacUrl`.